**Letting Claude click through a native app**

Dmitri tests an accounting program that has only a graphical interface. He describes each screen to Claude in words, and he would prefer that Claude open the program and operate it. His team has Windows laptops, Macs, and one Ubuntu workstation.

The feature he needs is computer use, which lets Claude open apps and control the screen. Availability depends on the interface and the operating system. Claude Desktop offers app and screen control on macOS and Windows. In the Claude Code CLI, computer use is enabled via `/mcp` on macOS. The Linux desktop app, which is in beta, doesn't have Computer Use yet.

Dmitri's Windows colleagues should use Claude Desktop, the Mac users can choose Desktop or the CLI, and the desktop app on the Ubuntu workstation can't do this job for now.